**Shortest path from a sentence to a typed value with Claude in Rust?**

*I have text like "two-word product, one price" and want fields, not a string.*

Use structured outputs, where Claude's reply is JSON that fits a type you define. In the Anthropic Rust SDK (beta), enable the `schemars` Cargo feature and call `parse()` where you would call `create()`. The SDK deserializes the reply, and the value is in `parsed_output`:

```rust
#[derive(serde::Deserialize, schemars::JsonSchema)]
struct Order {
    product: String,
    /// Unit price in dollars
    price: f64,
}

let question = MessageParam::user("Extract the order: one desk lamp for $19.99");
let params = MessageCreateParams::builder()
    .model(Model::ClaudeOpus5_6)
    .max_tokens(1024)
    .messages([question])
    .build();
let reply = client.messages().parse::<Order>(params).await?;
let Order { product, price } = reply.parsed_output?;
```

Keep the `?` after `parsed_output`.